A missing `#!/bin/bash` shebang, a script that was never made executable with `chmod +x`, and a wrong path in the `hooks.json` configuration file are the three things to rule out when a Claude Code hook does not run. For the path, the advice is to use `${CLAUDE_PLUGIN_ROOT}`. This checklist appears under "Hook doesn't execute" in the README for the hook-development utility scripts of the plugin-dev toolkit.